# Questions about three flags in a `/claim-chart` patent parse

The `/claim-chart` skill, in the litigation-legal plugin of Anthropic's claude-for-legal repository, tells Claude to mark certain claim language while parsing a patent claim. These answers explain three of the marks for a reviewing attorney.

**What does `preamble-limiting: unresolved` mean?**
Whether a claim's preamble limits the claim is a matter of claim construction, for which the skill cites *Catalina Marketing Int'l, Inc. v. Coolsavings.com, Inc.*, 289 F.3d 801 (Fed. Cir. 2002). Claude is to apply the flag unless the construction order resolves the question.

**When does `indefinite-112f` appear?**
It concerns means-plus-function language under §112(f), which covers every "means for [function]" phrase or non-structural functional term. Such language reaches the structure disclosed in the specification plus equivalents, and Claude must cite that structure by column and line. The flag appears when the specification fails to disclose structure.

**Why is a row marked `structural-term-cognate`?**
The element recites a structural noun that has a common cognate, or near-equivalent, in the field's prior art. The flag goes in `_constructions`, and the row defaults to `literal-construction-dependent` instead of `literal`. The default does not apply if the specification expressly defines the term or a Markman order forecloses the ambiguity, and the attorney can demote the row to `literal` once either does. The skill says these terms are the most commonly disputed at Markman and that presuming a literal read under-flags risk.

**Which words trigger that flag?**
The skill's list is non-exhaustive:

- Fasteners and anchors: barb, thread, projection, ridge, fin, tooth
- Fluidics and catheters: lumen, channel, bore, passage, conduit
- Mechanical housings: hub, boss, flange, collar, shoulder
- Fasteners and joints: socket, recess, pocket, cavity
- Electrical: contact, terminal, pad, lead
- Optical: lens, reflector, window, aperture
- Structural: wall, member, support, strut, rib
- Surfaces: surface, face, interface